A null in a user's Claude Tag active-day figure has two possible causes in the Claude Enterprise List User Activity endpoint (`read:analytics` scope). Either the request could not read Claude Tag data at all, or the row is not filtered by project and none of the days it covers was measured. When the data is readable and the row comes from a `project_id` filter, the value is 0. These rules govern `claude_tag_metrics.active_day_count`, the count of days active in Claude Tag in Slack.